After a group is deleted in a Claude Enterprise organization, or a department or cost center value stops existing, team leads with delegated smart reports access lose that item from their selections. It also vanishes from the admin-side view of what they may report on. Assigning replacement values falls to whoever manages access (Owners, Primary Owners, or custom roles holding **Analytics** plus **Identity & Access**), and it is done by opening the delegate's row in **Manage access**.